The model picker is where a Claude Fable model is chosen in Claude on the web, Claude Desktop, and Claude Mobile. Its entries for these models read "Fable 5.2," "Fable 5.1," and "Fable 5," and selecting one requires a paid plan, since the Free plan does not have them. Claude Cowork adds a condition of its own: Fable models work there only with the latest version of Claude Desktop.